The effort setting stands in for a thinking budget in Claude's Managed Agents. A developer sets it on the agent's model. The substitution is needed because extended thinking, the legacy feature in which a request gives Claude a token budget for reasoning through `budget_tokens`, is not available in Managed Agents and can be set only on the Messages API. Managed Agents selects the thinking mode itself: manual thinking with a fixed, unchangeable budget on Claude 4.5 models, and adaptive thinking on newer ones.